# How to create a Managed Agents agent on Amazon Bedrock with curl

Claude Managed Agents on Amazon Bedrock is a beta API. You create an agent by sending a POST request to `https://bedrock.$AWS_REGION.amazonaws.com/anthropic/v1/agents`.

1. Put your Region and AWS credentials in environment variables. Only a caller signed in as an IAM role can create an agent.
2. Have curl sign the call with AWS SigV4, using `--aws-sigv4` and `--user`, and pass the session token in the `x-amz-security-token` header.
3. Add the content type, version and beta headers.
4. Send a JSON body with the role, model and name, plus any optional fields.

```bash
curl https://bedrock.$AWS_REGION.amazonaws.com/anthropic/v1/agents \
    -H 'Content-Type: application/json' \
    -H 'anthropic-version: 2026-10-21' \
    -H 'anthropic-beta: managed-agents-2026-04-01' \
    --aws-sigv4 "aws:amz:$AWS_REGION:bedrock" \
    --user "$AWS_ACCESS_KEY_ID:$AWS_SECRET_ACCESS_KEY" \
    -H "x-amz-security-token: $AWS_SESSION_TOKEN" \
    -d '{
          "execution_identity": {
            "role_arn": "arn:aws:iam::111122223333:role/ExampleAgentRole",
            "type": "aws_role"
          },
          "model": "us.anthropic.claude-sonnet-5-5",
          "name": "My First Agent",
          "description": "A general-purpose starter agent.",
          "metadata": {"foo": "bar"},
          "skills": [{"path": "/workspace/skills", "type": "sandbox_path"}],
          "system": "<system prompt>",
          "tools": [{"type": "agent_toolset_20260401"}]
        }'
```

The required `execution_identity` object names a fallback IAM role. A session of this agent can take that role when the request creating the session supplies none. Sessions are not confined to it, since a create-session request is free to name a different role.

A 200 response carries an object whose `type` is `"agent"`. Its `id` looks like `agent_011CZkYpogX7uDKUyvBTophP`, and `version` is 1 for a new agent. The configuration comes back in `name`, `description`, `model`, `system`, `tools`, `skills`, `mcp_servers`, `multiagent`, `metadata` and `execution_identity`. The remaining fields are `created_at`, `updated_at`, `archived_at`, `created_by` and `resource_arn`.